So that the external decider process can see every request, each CONNECT has its TLS terminated at the proxy, and no tunnel stays opaque. A client also cannot open a tunnel to one host and name another inside it, because both the TLS server name and the Host header have to match the CONNECT target. Non-ASCII hosts and unusual request targets are not rewritten into a normal form; they are rejected ahead of any question to the decider. These rules are enforced by srt-proxy, from Anthropic's Sandbox Runtime.